**Q: Async sounds strictly better, so I plan to enable async tools on every Claude Managed Agents session. We also have a service with its own hand-written tool loop. Same feature there?**

No on both counts. Async tools, a beta feature that lets the agent keep working while tool calls run, help when a call is slow, such as a deploy lasting minutes. When all of your agent's tool calls are short, a session without async tools is simpler. Since you opt in per session at creation, you can enable the feature only where long calls occur.

For the service that runs its own tool loop, the Managed Agents feature isn't the right one. Use async tools on the Messages API instead.